# Four Misconceptions About the Prefix Check on Claude Opus 5.6

Claude Opus 5.6 has preserved thinking. When you send its thinking blocks back on the Claude API, a prefix check tests whether `system`, `tools`, and the earlier messages match what came before each block originally. These four beliefs about the check are wrong.

**"The API diffs this request against my last one."** It doesn't. Each block carries a `signature` holding a fingerprint of its prefix, recorded when Claude produced the block. That record is the reference, block by block, and the previous request is ignored.

**"Thinking is tied to a session, so a new worker or user breaks it."** The check examines content and nothing else. Sessions, IDs, and users aren't inputs. Identical content passes whether it arrives in a fresh request or in a fork of the conversation.

**"Anything that shrinks Claude's context invalidates thinking."** The comparison is made on what you sent, which can differ from what Claude read. Context editing and compaction at a token threshold alter only the reading side, so neither ever counts as a change. Don't extend this to on-demand compaction, which has separate conditions that kept thinking must meet to stay valid.

**"If my request body is identical, I'm always safe."** Two kinds of content are fetched by the API, and for them the fetched content replaces what you sent in the comparison. One is a file sent by URL. The other, on the Claude API, is an MCP tool list. An unchanged URL string therefore isn't what gets compared; the file behind it is. With the MCP connector, pin each server's tool list.